**Measuring drops or reading the rejection sentence**

On Claude Haiku 5.5 and other preserved-thinking models, an edited history either loses thinking blocks or fails with a 400, depending on `prefix_mismatch_behavior`. To see the wording of that 400 from the Claude API, replay captures with the value "error":

```text
python3 shared/preserved-thinking-migration/drop_block_probe.py captures/ --yes --mode error
```

To measure the dropped blocks, use `drop_block` mode over the same folder, in which each file is a single conversation:

```text
python3 shared/preserved-thinking-migration/drop_block_probe.py captures/ --yes --json probe.json
```

Both commands run the Python probe `drop_block_probe.py`.